`token_type`, `service_tier` and `cost_type` each add a different view to `GET /v1/organizations/analytics/cost` in Claude Platform's Usage and Cost Analytics API.

```
group_by[]=token_type
group_by[]=service_tier
group_by[]=cost_type
```

With `token_type`, the cache split appears as money rather than tokens. Adding `service_tier` exposes the spend that already goes through batches, although Claude Enterprise organizations cannot use that split. Under `cost_type`, charges for `web_search`, `code_execution` and `session_usage` arrive as separate rows.